A team that builds on Managed Agents and wants AWS IAM access control and AWS Marketplace billing can have first-party API behavior with three Managed Agents exceptions. These are a 6-hour cap on running without user events, no memory stores for sessions on self-hosted environments, and an AWS-specific way for self-hosted workers to authenticate. Amazon Bedrock's feature subset is not the guide to what works here, because Bedrock is a separate, partner-operated service. The offering described is Claude Platform on AWS, which Anthropic operates.